A bootcamp instructor has a more recent release of Anthropic's Python library installed and wonders whether an existing workshop still lines up with it. The `AGENTS.md` of the "Ship Your First Managed Agent" workshop, in Anthropic's repository anthropics/cwc-workshops, records the version that the workshop was tested with:

```
anthropic==0.116.0
```

The workshop's `agent.py` has stubs, which are unfinished placeholder functions, and their comments give the exact call shapes to use. A newer SDK might disagree with one of those shapes. For that case, `AGENTS.md` tells the coding agent to "say so instead of guessing." The instruction is to report the mismatch to the learner, not to improvise a different call. The README also notes that the workshop is a sample and is not maintained.